Organizations in regulated industries already face requirements that line up with Zero Trust, according to Anthropic, which points to HIPAA, FINRA, GDPR, FedRAMP, and the EU AI Act as imposing them. Anthropic also says that deadlines for adoption are getting closer while competition keeps the deployment of AI agents from slowing. Both points come from its guide "Zero Trust for AI Agents".